**Unity environment variables in the Zoom Plugin**

The Video SDK Unity reference in the Zoom Plugin, a partner-built Claude plugin in the GitHub repository anthropics/knowledge-work-plugins, lists five environment variables in its table. Three are marked as required and two as runtime values.

```
ZOOM_VIDEO_SDK_KEY         required
ZOOM_VIDEO_SDK_SECRET      required (server only)
VIDEO_SDK_TOKEN_ENDPOINT   required
VIDEO_SDK_SESSION_NAME     runtime
VIDEO_SDK_USER_NAME        runtime
```

The plugin itself helps with planning, building and debugging Zoom integrations, and this reference covers configuration for a Unity app that uses the Zoom Video SDK.